`allowModsToWriteUserSettings`, once on in Claude Code's `sec-default` security mod, gives a person's mod access to the user settings file. The mod can set `autoMode`, `permissions`, `hooks` and `env` there and remove the person's own deny rules. This holds even where the host sets `CLAUDE_CODE_RESTRICT_PERSONAL_CONFIG`. Values from managed settings still win. The controls that sit beside the option are `allowManagedPermissionRulesOnly`, `allowManagedHooksOnly` and `forceHotReloadPrompt`.